A team that wants shorter replies from Claude in Claude Code, or any other change to their phrasing and format, can distribute that preference in a plugin. The author writes a Markdown file with frontmatter such as `name`, `description` and `keep-coding-instructions: true`, followed by the instructions, and saves it at `output-styles/<name>.md`. This component is an output style. Users find it in `/output-style` with the plugin's prefix, so `terse` from `my-plugin` is listed as `my-plugin:terse`.